**`SKILL.md` commands and the `scripts/` directory in Agent Skills**

`SKILL.md`, the file that holds an Agent Skill's instructions, and `scripts/`, a directory inside the skill, are the two places from which a skill gets an agent to run shell commands. In `SKILL.md`, the author can reference an existing package directly as a one-off command. In `scripts/`, the author bundles reusable executable scripts that the instructions then tell the agent to run.

```bash
# One-off command written in SKILL.md
uvx ruff@0.8.0 check .

# Bundled script
python3 scripts/process.py --input results.json
```